**Briefing: Claude in Chrome transcripts in the Compliance API (September 18, 2026)**

Anthropic's changelog entry of September 18, 2026, is headed "Compliance teams can now get transcripts of Claude in Chrome sessions." It is labeled Beta, filed under the product Claude, and tagged for Security and Legal departments and for the Enterprise account type.

**What changed.** The Compliance API has a set of endpoints called the local session endpoints. According to the entry, these endpoints now also return transcripts of Claude in Chrome sessions, which are the sessions in which people work with Claude in the browser.

**Who has it.** The capability was announced in beta for Claude Enterprise organizations.

**How access works.** An organization reaches the transcripts with the Compliance Access Key it already holds, together with the `read:compliance_user_data` scope. Both parts belong to the instruction that Anthropic gives: the existing key and that specific scope.

**Why Anthropic says it matters.** In Anthropic's words, "Work people do with Claude in the browser can now be part of the same compliance review as Cowork and Claude Code." For a Claude Enterprise organization using the beta, browser sessions can therefore sit in one review alongside those two products.